**How to review Claude's edits in the Claude Code diff panel**

The diff panel is the view that `/diff` opens beside the conversation in Claude Code's fullscreen rendering. These steps assume v2.1.287 or later, a git repository and a terminal of 110 columns or more.

1. **Open it.** Run `/diff`. The changed files are listed with counts of added and removed lines, and each file's diff appears below the list. Claude Code refreshes the contents whenever Claude edits a file or runs a shell command.
2. **Move around.** Click a file's row to jump to that file, and use the mouse wheel to scroll the panel. If the file list is too long to fit, scroll it with `Alt+Up` and `Alt+Down`, or with `Ctrl+Up` and `Ctrl+Down`.
3. **Reveal what is hidden.** Test files and generated files are skipped, and changes from before this session are collapsed into one line at the bottom. Click either count line to expand it.
4. **Narrow to one turn.** Once Claude has edited files, a `source` picker appears in the header. Click it, select a turn such as `T1` or `T2` with `Up` and `Down`, and press `Enter`. Choose `Current` to go back to the working tree.
5. **Ask about a file.** In the `Current` view, click `ask` at the right of the file's name above its diff. That diff goes along with your next prompt, and the button shows `asked ✓` until you send it. Clicking `ask` on a second file replaces the first file's diff.
6. **Close it.** Run `/diff` again, or click the `✕` in the header.